To keep an agent's local file deletions from ever removing memories in the store, a self-hosted Claude Managed Agents worker (beta) can use `"disabled"` (Go `environments.MemorySyncDeletionsDisabled`). To preview removals in the log first, choose `"log_only"` (Go `environments.MemorySyncDeletionsLogOnly`). Left at the default `"enabled"` (Go `environments.MemorySyncDeletionsEnabled`), the store's copy goes once a subsequent sync finds the file still missing. None of these choices changes uploading or downloading. They are set through the `EnvironmentWorker` option `memory_sync_deletions`, spelled `memorySyncDeletions` in TypeScript and `MemorySyncDeletions` in Go.